**One giant "run command" tool in a CAD assistant**

To stay under a cap on its older model, the developer of a CAD assistant folded 140 drawing commands into a single tool that takes a command name and loose arguments. Validating those arguments became hand-written code.

Claude Sonnet 5.6 removes the reason for that workaround. Its schema complexity limits are higher than on Claude 5.5 and earlier models: one request can hold 256 strict tools, where the earlier cap was 20. The limits on optional parameters and union-type parameters don't apply either. Each command can become its own strict tool, marked `strict: true` with `additionalProperties: false` on every object in its schema.

Two cautions hold. The other JSON Schema limitations still apply, since strict tool use supports only a subset of JSON Schema, and `strict: true` belongs only on tools that need it.